MongoDB Atlas (Managed MCP), a plugin in the Claude marketplace, includes eight skills. In the order its listing gives them, they are `mongodb`, `mongodb-atlas-stream-processing`, `mongodb-connection`, `mongodb-natural-language-querying`, `mongodb-qe-size-estimation`, `mongodb-query-optimizer`, `mongodb-schema-design`, and `mongodb-search-and-ai`. The first is described as the official skill for MongoDB and Atlas, and each of the other seven addresses a particular area of MongoDB work.